**Other causes of `429` in the Plugins API**

A `429` from the Claude Enterprise Plugins API has causes beyond the per-minute request limits. An upload, a change of the served version (the version members are served), or a marketplace validation can return `429` with `retry-after` when the service briefly has no capacity for another one. An upload also returns `429` when the organization has exceeded its content-scan rate. Handle all of these the same way: wait for `retry-after`, then retry.